Per-subagent evals are kept under the single-agent-loop-kit's Baseline step. Once a subagent is folded, meaning turned into a skill and tools inside the main agent, its eval becomes that skill's own eval and is pointed at the main agent. Where one shared eval set uses tags or groups, each group is treated as that subagent's slice and is read separately after the fold. A dataset that has no runner is simply noted, and it gets a runner only if it would become part of the main metric.